Concurrent Claude Agent SDK sessions all start in your application's working directory by default. To give each one a directory of its own, supply a different `cwd` in every session's `query()` options. Python code does this through `ClaudeAgentOptions` and reads messages with `async for`:

```python
import asyncio

from claude_agent_sdk import ClaudeAgentOptions, query


async def main():
    async for message in query(
        prompt="Summarize the files in this directory",
        options=ClaudeAgentOptions(cwd="/work/session-a"),
    ):
        print(message)


asyncio.run(main())
```

TypeScript code writes `query({ prompt, options: { cwd: "/work/session-a" } })`, imported from `@anthropic-ai/claude-agent-sdk` and iterated with `for await`.